Teams that do not write Python cannot import the `anthropics/commerce-agents` packages, so they port them. Each module keeps its name, and the tools keep the order found in `tools/registry.py`. The port carries over `test_prompt.py` and `test_gates.py` from the role's `core/tests/`, `test_fencing.py` from `commerce-common/tests/`, and `FakeClient` from `commerce_common/testing.py`. Whether to emit `ui_partial` is a choice the port makes, with `parse_partial_json` in `streaming.py` as the relevant code. This procedure is laid out by `/scaffold-commerce-agent` in the commerce-builder plugin.